Listing a Claude Managed Agents session's files can return more entries than the agent wrote. If `data.csv` was mounted as an input, it shows up beside the agent's outputs, since the beta Files listing scoped to a session covers both kinds. To collect outputs in Python, filter the list before downloading anything and keep only entries whose `downloadable` value is true.

```python
listing = client.beta.files.list(scope_id=session.id, betas=["managed-agents-2026-04-01"])
to_fetch = [f for f in listing.data if f.downloadable]
```